**A calm day reported as a failure**

The campground manager at a state park complains to her nephew, who built her weather helper: on clear days it reports that something went wrong. His Model Context Protocol (MCP) tool raises an error whenever it finds zero warnings.

The MCP weather server tutorial for the Python MCP SDK (2.4.0 or higher, Python 3.11 or higher) handles this differently. Its `get_alerts` tool treats "no alerts" as an empty list, not as an error. It returns a normal `CallToolResult` whose structured content has an empty `alerts` list and whose text reads `No active alerts for {state_code}.` It raises `ToolError` only when the request brings back no data or no `"features"` key. Here `alerts` is the Pydantic result, `state_code` is the uppercased state, and `format_alert` turns one alert into text lines.

```python
from mcp.types import CallToolResult, TextContent

if alerts.alerts:
    text = "\n---\n".join(format_alert(alert) for alert in alerts.alerts)
else:
    text = f"No active alerts for {state_code}."
return CallToolResult(
    content=[TextContent(type="text", text=text)],
    structured_content=alerts.model_dump(mode="json"),
)
```